**MCP notification: message shape**

An MCP notification, as defined in Model Context Protocol specification 2026-07-28, has two required fields and one optional field. In TypeScript notation:

```typescript
{
  jsonrpc: "2.0";
  method: string;
  params?: {
    [key: string]: unknown;
  };
}
```

The `jsonrpc` field is fixed at `"2.0"`, `method` is a string, and `params` is an optional object with string keys and values of any type. A notification MUST NOT include an `id` field. MCP requests differ on this point, because they must carry a string or integer ID.